`status` sits at the top level of the response from `mcp_oauth_validate`, the call that examines an `mcp_oauth` vault credential after a failed token refresh in Claude Managed Agents (beta). Such a credential holds an end user's OAuth tokens for an MCP server. The field sorts failures by whether they will last. `invalid` means the grant no longer exists or the OAuth server rejected the refresh with a 4xx, so the end user should be prompted to re-authorize. `unknown` covers transient errors (5xx, 429 or network failure), where you wait and retry. `valid` means the token works and no action is needed.